**`commands/complete-review.md` (Multi-Component Workflow example)**

`commands/complete-review.md` is the "Multi-Component Workflow" example in the command-development skill of the plugin-dev plugin (anthropics/claude-plugins-official). It demonstrates a single Claude Code plugin command that combines scripts, agents, skills and templates. The frontmatter hints at a file path as the argument and allows `Bash(node:*)` and `Read`. In the body, `@$1` is a file reference to the first argument, the file under review.

```markdown
---
description: Comprehensive review using all plugin components
argument-hint: [file-path]
allowed-tools: Bash(node:*), Read
---

Target file: @$1
```